**Elapsed-time clock across turns**

An elapsed-time clock in a multi-turn Claude API conversation is a series of readings, one added each time the application reports how long the task has run. Each fresh reading is appended after the newest user message. Readings from previous turns remain exactly as they were sent, even though they are now out of date. The reason is prompt caching, which depends on the start of the request matching the cached prefix: correcting or deleting an old reading rewrites earlier content, and the prefix would no longer match.